The unified HIPAA configuration, when applied to a chat-only Claude Enterprise organization, turns off several connections. An Owner restores them in Organization settings:

- **Connectors whose terms no Owner accepted:** tool permissions become Blocked. In Connectors, accept the terms and set permissions again, one connector at a time.
- **Built-in GitHub integration:** off even if its terms were accepted. Restore it in Connectors.
- **Desktop extensions whose terms no Owner accepted:** removed from the allowlist. Add each again in Connectors > Desktop extension allowlist.
- **Network egress:** off unless an Owner accepted its terms, with the domain list kept. Restore it in Capabilities > Code execution.